TAMKO Building Products reported that, with AI and Claude, it reduced restarts on the polyester mat line at its Columbus, Kansas, plant by 95%. CEO David Humphreys told Anthropic that restarts had fallen to about one for every 1.2 million square feet of mat, and that the line was running at 95 percent uptime and faster than before. TAMKO had been running out of capacity there and had planned another plant. It no longer needed to build one, which avoided about $60 million of capital.